**Your security duties when running MCP Tunnels**

*Since the tunnel is encrypted and Anthropic supplies the gateway, I figured we could skip auth on our MCP servers and leave security to Anthropic. Reasonable?*

That plan leaves out your half of the work. MCP Tunnels, in private beta, connects Claude to private-network MCP servers under a shared responsibility model, and authentication on those servers is explicitly yours. Your organization is responsible for:

- Following Anthropic's MCP Tunnels guidance and any subsequent guidance.
- Securing the tunnel token and the TLS private keys.
- Configuring your MCP servers to use OAuth authentication as described in the MCP spec.
- Restricting access to gateway hosts and MCP servers to appropriate personnel.
- Notifying Anthropic if you suspect the system has been compromised.